**Q: I thought the client classes in the Anthropic SDK for Java all sat in one package, so I tried importing `AnthropicOkHttpClient` from `com.anthropic.client`. What are the right imports?**

The two classes live in different packages. `AnthropicClient`, the type of the client that talks to the Claude API, is in `com.anthropic.client`. `AnthropicOkHttpClient`, the class whose `fromEnv()` method creates that client, is one level deeper, in `com.anthropic.client.okhttp`.

```java
import com.anthropic.client.AnthropicClient;
import com.anthropic.client.okhttp.AnthropicOkHttpClient;

AnthropicClient client = AnthropicOkHttpClient.fromEnv();
```

Both imports are used in that last line: one names the variable's type and the other supplies the method. The `fromEnv()` call configures the client from the `ANTHROPIC_API_KEY` environment variable.